# Two Ways to Track IP Deadlines: Command and Scheduled Agent

Anthropic's IP Counsel Plugin (`ip-legal`, in the claude-for-legal GitHub repository) draws a line between commands and agents. A command runs when the user invokes it, which suits active work on a matter. An agent runs on a schedule and covers what moves while nobody is looking. Deadline tracking exists in both forms.

| | `/ip-legal:portfolio` | ip-renewal-watcher |
|---|---|---|
| Kind | Interactive command | Scheduled agent |
| When it runs | When invoked | Weekly by default |
| Window | Next 90 days | Next 90 days |
| Deadlines covered | Renewal, affidavit, maintenance | Renewals, affidavits, maintenance |
| Result | Registrations grouped by urgency | A ranked deadline report that it posts |

Behind the command is the portfolio skill, which holds the registration register (the record of the practice's IP registrations) along with renewal deadlines and a status dashboard. The ip-renewal-watcher agent watches that portfolio register and computes what is coming due. A paralegal who wants an answer now types the command, while the agent delivers its report at its cadence without being asked.

Connectors affect where portfolio material travels. With Google Drive or Slack connected, portfolio exports route through the channel the user designated, as do cease-and-desist templates and enforcement-log updates. Research connectors serve other skills: patent research lets the freedom-to-operate (FTO) and prior-art skills pull references automatically instead of depending on lists the user supplies, and a case-law tool lets clearance and infringement-triage verify precedent and check that a cited case is still good law.